# Code review: a script that resumes a Claude Code session

The submitted line:

```bash
claude -p --resume "$SESSION_ID" --output-format json "summarize progress" > out.json
```

**The argument is fine.** `claude --resume` takes a session ID, as here. It would equally accept a session name, or the absolute path of a `.jsonl` transcript file.

**The line fails if that session is still running in the background.** In Claude Code v2.1.285 and later, `claude --resume <session>` on a running background session normally runs `claude attach` in the same terminal and sends any command-line prompt as the next turn beforehand. Don't count on `-p` to prevent that: typed at a terminal, `claude -p --resume <session> "prompt"` attaches as well.

This command never reaches the attach step, for two reasons. It redirects output, and `--output-format json` is a flag that reads the output. Claude Code therefore sends nothing, prints how to open or stop the session, and exits with status 1. The same refusal follows from piped input, `--json-schema`, configuration flags like `--model`, `--settings` or `--permission-mode`, limiting or rewinding flags like `--max-turns` or `--max-budget-usd`, and agent view being turned off.

**Option 1: work on a copy.**

```bash
claude -p --resume "$SESSION_ID" --fork-session --output-format json "summarize progress" > out.json
```

`--fork-session` resumes a copy of the conversation.

**Option 2: continue the original.** This one applies when agent view is on.

```bash
claude stop <id>
claude -p --resume "$SESSION_ID" --output-format json "summarize progress" > out.json
```

Stopping the session and repeating the command continues the conversation itself, with your flags in effect. Choose it when the new turn should belong to the original conversation.